A line such as "Progress: 3/6 steps complete", or "Progress: 2/2 research steps complete", tells the user how far a protocol workflow has come. Alongside those on-screen indicators, the file `waypoints/intervention_metadata.json` is to be updated each time a step is done. Both duties are assigned to Claude by the progress-tracking instructions of the clinical-trial-protocol-skill, which is part of the anthropics/life-sciences repository.